CLAUDE.md is the file where information goes when Claude Code should remember it across sessions. A CLAUDE.md file might have sections for commands, important notes and architecture. With those points written down, Claude does not have to rediscover them from scratch. The file is especially relevant alongside `/clear`, the command that removes everything from Claude's context and leaves no memory of the previous session.